A procurement analyst at a logistics firm is drafting a shortlist of security vendors and gets a question from her manager: which established security and consulting companies are already building on Anthropic's models for vulnerability work?

Anthropic answered part of this in an article dated May 21, 2026, titled "How our partners are putting Opus to work for cybersecurity." It named Wiz, Palo Alto Networks, and Accenture as companies using Claude Opus. According to Anthropic, these partners were using Claude Opus for two purposes: to find and fix vulnerabilities faster, and to deploy AI defense at scale.

The wording was "companies like Wiz, Palo Alto Networks, and Accenture," so the three names are examples. The analyst can record them as partners Anthropic identified in May 2026 as using Claude Opus for cybersecurity, and attribute the description of their use to Anthropic.